**Question.** I'm drafting our change policy. Should adding an Agent Skill go in the same bucket as a docs tweak, or does it need something heavier?

**Answer.** Put it in the bucket you use for installing software on production systems, and apply the same rigor. An Agent Skill is a directory with a `SKILL.md` file and possibly more markdown, scripts and resources, and its content directs what Claude does. A malicious Skill can direct Claude to run arbitrary code, access sensitive files, or transmit data externally.

Your policy should state one hard rule: never deploy a Skill from an untrusted source without a full audit. The enterprise review checklist spells out that work, starting with reading every file in the Skill directory and running bundled scripts in a sandboxed environment.